Claude in Amazon Bedrock is a way to call Claude from your own AWS account. Access runs through your AWS sign-in, so you don't need an Anthropic API key. The usage from your requests is billed to AWS and shows up on your AWS bill. Once the account's permissions and your sign-in are in place, one short Python file is enough to get a first reply from Claude.